**Matching a FHIR Bundle reply to its request**

To tell whether a FHIR server is answering a batch or a successful transaction, a client can read one value in the returned Bundle. A reply marked `"batch-response"` follows a request marked `"batch"`, while `"transaction-response"` follows a `"transaction"` request that succeeded. Request and reply alike declare `"resourceType": "Bundle"`. In the examples of Anthropic's `fhir-developer` skill, from the Claude for Healthcare plugin, the field holding this value is `type`.

```json
"resourceType": "Bundle",
"type": "batch-response"
```